Beatriz has a single Confluence service account and wants Claude to use it in four Slack channels spread across different teams, without entering the secret four times.

Claude Tag gives an admin two ways to use one credential in several places. The first is a bundle, a named set of access, that holds nothing but this connector; Beatriz then adds each channel under the bundle's **Where it applies**. The second is to add the connector on the **Claude's connectors** tab in **Organization settings > Claude Tag**. That route needs prompt follow-up: a service's first credential there is on in every workspace and channel as soon as it's saved, so she should choose its places under **Assign access** on the connector's page right after saving. Either way she needs the **Owner** role or the **Claude Tag Admin** permission.